Priya maintains a Model Context Protocol (MCP) server that borrows the client's language model through sampling. After reading about tool calling in sampling, she wanted to plan which neighboring abilities arrived with it and which did not.

The proposal to check is SEP-1577, Sampling With Tools, an MCP Standards Track proposal created 2025-09-30 that has since reached Final status. It added `tools` and `toolChoice` to `sampling/createMessage`. Five areas were named only as possible follow-ups: streaming, cache friendliness, agentic loops that the client runs over server tools, clients exposing tools to servers, and simpler structured outputs. The SEP kept them out of scope while taking care not to block them. Priya should plan as if SEP-1577 delivers none of the five, and consult the current MCP specification and changelog, since the SEP is a historical record.